Two engineers at a board-game publisher disagree over lunch about their rules-checking agent. One says the product they use never qualifies for Zero Data Retention (ZDR). The other recalls that running it on your own machines changes the answer.

Each has part of it. Claude Managed Agents, which is in beta, is not eligible for ZDR, because sessions are stateful resources whose transcripts persist until you delete them. The single exception is self-hosted Claude Managed Agents under Legacy ZDR, where the customer stores the session data themselves. The name matters here. Self-hosted Claude Managed Agents means the whole Managed Agents service running on your own infrastructure. A self-hosted sandbox is a separate option, an environment setting for where sessions run. The ZDR exception is stated for the self-hosted service, and it carries the Legacy ZDR condition.